# Pull request description: add a Managed Agents webhook endpoint

**Summary.** This change adds a Flask route that receives Claude Managed Agents webhooks through the Anthropic Python SDK, replacing our polling loop for session state.

```python
@app.route("/webhook", methods=["POST"])
def webhook():
    try:
        event = client.beta.webhooks.unwrap(
            request.get_data(as_text=True),
            headers=dict(request.headers),
        )
    except Exception:
        return "invalid signature", 400

    if event.id in seen_event_ids:
        return "", 204
    seen_event_ids.add(event.id)

    data = event.data
    match data.type:
        case "session.status_terminated":
            session = client.beta.sessions.retrieve(data.session_id)
            update_job_record(session)

    return "", 204
```

`seen_event_ids` and `update_job_record` belong to our application.

**Flow.** Once the signature checks out, the route selects a branch by `data.type`, fetches the session because the payload carries only IDs, and returns a 2xx so the delivery is acknowledged. `session.status_terminated` fires on completion as well as on error, and the endpoint must be subscribed to that type in the Console to receive it.

**Why we dedupe on `event.id`.** Anthropic may retry a delivery. The top-level `id` is issued once per event, and every retry carries it unchanged, so a second sighting means a repeat. Repeats still get a 204.

**Alternative considered.** The `webhook-id` header holds the identical `whe_...` value and would serve equally well as the key. We used the body copy because `unwrap()` already returns it.

**Why `data.session_id`.** The payload also has `data.id`, but that field is deprecated. Resources should be looked up by the ID field named after them, so reviewers should flag any use of `data.id`.